To avoid repeating work that someone else has started, a would-be contributor should look through the existing issues and pull requests first. Someone with an idea for a new example or guide is asked to share it on the issues page. Welcome input ranges from a typo fix or a suggestion to a new guide or an improvement to one already there. These requests come from the Contributing part of the Claude Cookbooks README in anthropics/claude-cookbooks.